**Q: I maintain an open-source package that wraps the `anthropic` Python SDK. For 1.x I plan to call `httpx2.alias_httpx()` when my package is imported, so users get the fix for free. Good idea?**

No. `httpx2.alias_httpx()` is for applications only and should never be added to a library's import path on behalf of that library's users. It changes what `import httpx` and `import httpcore` resolve to for the whole process, and it raises `RuntimeError` if either has already been imported.

A library moving to SDK 1.x edits its own imports to `httpx2`, the fork of `httpx` that 1.x runs on. In a module that uses `httpx` only for the SDK:

```python
import httpx2 as httpx
```

If the module also uses `httpx` for other services, import both and switch only the SDK-bound objects to `httpx2`.